**Troubleshooting: Create Federation Issuer does not return 200**

*Applies to:* `POST /v1/organizations/federation_issuers` in the Claude API, the call that registers an OIDC issuer for workload identity federation.

*What success looks like.* A call that worked answers with HTTP 200 and an object with `"type": "federation_issuer"` and a tagged `id` such as `fdis_01SDCCSbTxrXDpWc1phhtcfK`, with the `fdis_` prefix. Anything else calls for the checks below.

*Check 1: look for an endpoint-specific code.* Parse the response body and read `error.details.error_code`. That nested field is where an error particular to this endpoint is named. Create Federation Issuer has exactly one such code:

| `error.details.error_code` | HTTP status |
|---|---|
| `sandbox_egress_restricted` | 403 |

On a 403, compare the field with `sandbox_egress_restricted` before concluding anything, since the status number alone does not name the code.

*Check 2: consider the general errors.* The short table above is not the full set of possible failures. Like every method of the Claude API, this endpoint can also return the general HTTP errors, so a failure without `sandbox_egress_restricted` is still an expected kind of response.

*Check 3: inspect the credential.* The endpoint requires an OAuth access token with the `org:admin` scope, obtained from `ant auth login --scope org:admin` or a workload identity federation rule. Admin API keys are not accepted.

*Check 4: rule out a reused name.* A 409 results when the `name` slug already belongs to another issuer in the organization.